A developer at a bookstore chain needs to pull a database query out of a model's reply so that his code can run it. His workaround hunts for the word SELECT and guesses where the statement ends.

The Claude Cookbook guide "Text to SQL with Claude" (September 23, 2024), which calls `claude-sonnet-5-5` through the Claude API from Python, marks the boundaries in advance. Its prompt ends with this instruction:

```
Provide only the SQL query in your response, enclosed within <sql> tags.
```

With the reply's text stored in `result`, one line of Python extracts the query:

```python
sql = result.split("<sql>")[1].split("</sql>")[0].strip()
```

The first `split` takes what follows the opening `<sql>` tag, the second keeps what precedes the closing `</sql>` tag, and `strip()` removes whitespace at either end. He adds the instruction to his prompt, deletes the keyword search, and hands `sql` to his database code.